**Async tools and the price of an interrupt**

Async tools affect how the status of a Claude Managed Agents session (beta) should be read. A session that has them can show `running` during periods when the agent is doing nothing but waiting. Updating the agent's `tools` or `mcp_servers` requires `idle`, so a developer might send `user.interrupt` to get there. That interrupt has a consequence: the work that the agent was waiting for is ended.